**Which Claude API features can I pair with structured outputs? Mainly curious about batches, counting tokens, and streaming.**

All three are compatible with structured outputs, the feature that holds Claude's response to a schema you supply.

- Batch processing handles structured output requests at scale, and it comes with a 50 percent discount.
- Token counting gives you a token count without compiling the schema. Compilation is the step the API performs on a JSON output schema before Claude runs, and it can add latency when the schema is large.
- Streaming delivers the structured result in pieces as the response is produced.

JSON outputs (`output_config.format`) do have two incompatibilities to plan around: citations and message prefilling.